A wedding photographer keeps several years of client shoots on a Windows desktop and already talks to Claude about planning her week. She wonders whether an AI agent could also take on the repetitive image chores, and whether that work would happen on her own machine with the folders she already has.

Contenta Converter, a plugin listed in the Claude marketplace, is built for that arrangement. Its listing describes it as "Contenta Converter on your Windows PC from your AI agent" and states that it "Runs locally on your files." The listing also marks the included Contenta Converter component with "Runs on your computer." For the photographer, this means the image processing takes place on her Windows PC and acts on her existing files. To set it up, she opens the plugin's marketplace page and selects "Add to Claude."